**Worked example: a working-hours rule in Claude Enterprise**

Suppose a Claude Enterprise organization wants two things: prompts sent outside working hours should be refused, and a month's chats should be exportable later. Each goal belongs to a different feature, and following one prompt through time shows why.

1. **A member submits a prompt in claude.ai late in the evening.** The model hasn't run yet. Inference hooks operate at this moment, inline and ahead of inference.
2. **Anthropic asks for a verdict.** The conversation transcript goes to the organization's AI security server, the HTTPS service that evaluates each request.
3. **The server applies the rule and answers `deny`.** The request never reaches the model. The member sees the server's `deny_reason`, followed by the standing message that administrators configured.
4. **The next morning, another prompt gets `allow`.** Inference proceeds normally.
5. **Weeks later, the team exports the chats.** This job goes to the Compliance API, the feature for auditing and exporting what already occurred, including chats, files, and session transcripts.

The Compliance API couldn't have handled step 3. It acts after the fact, so stopping a request before the model sees it takes Inference hooks.

The working-hours rule reaches only what receives a verdict. Real-time allow or deny decisions apply to governed requests, meaning the inference requests behind a user's conversation or session, and to uploaded files that a file check (beta) covers. Anything outside those two groups gets no verdict. For example, the model calls that Code Review (research preview) makes on GitHub pull requests aren't governed and aren't sent to the server, while a local `/code-review` in Claude Code is governed. In voice mode, a denial usually ends the call with a general error message, without the deny reason.